**Q: Where does quote-build in Claude for Manufacturing get labor, burden and margin rates?**

The `quote-build` skill in the Claude for Manufacturing plugin resolves them in a fixed order; they are never asked for in the run and never invented.

1. The variables `MFG_LABOR_RATE`, `MFG_BURDEN_RATE` and `MFG_MARGIN_RULES`, checked by name and never printed. These win. A stored value for the same rate is never printed anywhere, only named as also held.
2. A confirmed rate in the `## Plant rates` file at `rates_path` (in an older profile, `### Commercial rates`), priced with no label.
3. A placeholder rate in the same place, priced and labelled.
4. Nothing found: the lines that the rate feeds are blocked by name, and the rest of the quote is still produced.